**Troubleshooting: the code execution tool produced a file, but no `file_id` came back**

*Symptom.* A Claude API request uses the code execution tool, which runs Bash commands and file operations in a sandboxed container. The command output shows that a report was built, yet the `content` list in the `bash_code_execution_result` is empty.

*Cause.* Capture depends on location. Every `bash_code_execution` call is given its own fresh, empty directory, exposed to the command as `$OUTPUT_DIR`. Once the command finishes, only the files at the top level of that directory are captured and listed as `file_id` entries. A report saved to `/tmp` remains in the container and is not returned.

*Recovery.* The file has not been lost. A response in which code ran carries a top-level `container` object holding an `id` and an `expires_at` timestamp. Send that ID in the top-level `container` request parameter, before the container expires, and ask for a copy. In the Python SDK, with `response` as the earlier response:

```python
followup = client.messages.create(
    model="claude-opus-5-6",
    max_tokens=4096,
    container=response.container.id,
    messages=[{
        "role": "user",
        "content": "Copy /tmp/report.pdf into $OUTPUT_DIR and list that directory in the same command.",
    }],
    tools=[{"type": "code_execution_20250825", "name": "code_execution"}],
)
```

*Prevention.* The tool's built-in description already instructs the model to share files by copying them into `$OUTPUT_DIR`, but the result's `content` list is never passed to the model. When your application needs the file, prompt for the copy and a directory listing within one command, so the `ls` output confirms the capture:

```bash
python /tmp/make_report.py && cp /tmp/report.pdf "$OUTPUT_DIR/" && ls "$OUTPUT_DIR"
```